**How to import an existing Claude Tag Slack channel into Terraform**

A Slack channel that is already set up for Claude Tag can be brought under the `anthropic_beta_claude_tag_slack_channel` resource of the Anthropic Terraform provider, which is beta pre-release software. Importing first matters, because the resource takes over an existing channel. The first apply clears any stored `enabled`, `instructions`, `model`, `environment_id` and `guest_policy` that the `settings` attribute leaves out, the plan does not list them, and the old values cannot be restored.

1. Run the `terraform import` command. In this example, `example_beta_claude_tag_slack_channel` is the resource name and `<id>` is a placeholder.

```shell
terraform import anthropic_beta_claude_tag_slack_channel.example_beta_claude_tag_slack_channel '<id>'
```

2. Run a plan to see what the channel stores, and add every setting you want to keep to `settings`. The `reply_mode` setting behaves differently from the five above: it keeps its current value when `settings` leaves it out.

3. Expect read-only attributes under `sources.reply_mode`. There are six: `slack_workspace`, `slack_parent_channel`, `slack_grid_channel`, `slack_channel`, `slack_default` and `default`. The nested schemas of the last two list no fields.

4. Look one level deeper for `slack_grid_channel`. It holds a read-only attribute named `slack`, described as "Slack's own identifiers for the channel under that other workspace." Inside it, `channel_id` is Slack's identifier for the channel and begins with `C` or `G`, as in `C0456EFGH`. Its sibling `workspace_id` is Slack's identifier for the workspace the channel is in and begins with `T`, as in `T0123ABCD`.